Grant deadlines change often, so a community arts nonprofit wants an agent that browses funders' websites and keeps a deadline file current. The worry is that one agent would both read strangers' pages and hold the pen.

Claude Managed Agents (beta) supports a design that splits reading from acting. One multiagent session contains three agents:

- The **lead**, which the session runs, hands out tasks and holds no built-in tools. The `predefined_agents` list of its `subagents` names the other two.
- The **fetcher** reads the web with `web_fetch` and `web_search` only, each with `allowed_domains`.
- The **writer** changes files or records, has no web tools, and keeps its tools on `auto` or `always_ask`.

Page text can still travel from the fetcher through the lead to the writer. The three agents also share the sandbox, its files and the vault credentials, so only tools and conversations are separated.